**`api_key` on a `foundry` upstream**

`api_key` in the `auth` block lets a Claude apps gateway's `foundry` upstream authenticate to Microsoft Foundry when the gateway runs outside AKS, ACI and App Service. The `${FOUNDRY_API_KEY}` form references an environment variable that the gateway resolves at boot. Quote `${…}` whenever it appears inside `{ }` in `gateway.yaml`. Foundry API keys are project-wide and don't rotate automatically.

```yaml
upstreams:
  - provider: foundry
    resource: example-foundry
    auth: { api_key: "${FOUNDRY_API_KEY}" }
```